**Same reports on every Enterprise plan?**

*I'm building one internal tool for two subsidiaries, one on usage-based Claude Enterprise and one on seat-based. Can I assume the Claude Enterprise Analytics API behaves identically for both?*

Only for engagement and adoption data, which every Enterprise plan gets. The cost and usage endpoints, which report token usage and cost over time per user and for the whole organization, depend on the plan type. They apply to usage-based Enterprise plans. On a seat-based Enterprise plan, they reflect usage credits only, so label that subsidiary's cost and usage figures as usage credits in your tool rather than comparing them directly with the other's.